Several Core Maintainers of the Model Context Protocol (MCP) have drafted a proposal themselves. Lena, an SDK contributor following the discussion, wonders why no working group has voted on it and whether she could route her own idea the same way.

This is Core Maintainer sponsorship of a Specification Enhancement Proposal (SEP). The Core Maintainers agree to sponsor the SEP and designate one of their number to represent them. That person consults the relevant working groups, but no separate working group approval is required. Lena should not count on this route: it is the exception, and in general Core Maintainers will not sponsor SEPs. It usually applies when the proposal comes from the Core Maintainers directly. For her idea, a working group is the usual sponsor.